A task that has to run independently, with its own specific tool permissions and its context isolated from the main conversation, calls for a subagent, meaning a specialized AI assistant that does discrete work and returns results to the main agent. Expertise that any agent should be able to apply calls for a Skill, a folder of instructions, scripts and resources that Claude discovers and loads dynamically. That division is the recommendation Anthropic gives in its guide "Skills explained."